A freelance designer named Noor follows a client's GitHub project and can see its pull requests, but she has no write access. She had watched staff engineers summon Claude by typing a short comment, so she copied it onto a styling change. No review started.

The engineers were using a comment command of Code Review, the feature for Team and Enterprise organizations in which Claude reviews GitHub pull requests. Only a person with write access to the repository can start a review with a comment command. Noor asks an engineer who has that access to post it:

```
@claude review
```

If she wants feedback without waiting for someone else, she can run the `/code-review` command on her branch in her own Claude Code session, which is available to anyone on any plan.